`id`, `created_at`, `organization_id`, `organization_uuid`, `actor` and `type` are the top-level fields shared by all Activity objects in the Claude Compliance API Activity Feed. `created_at` is an RFC 3339 string, and `type` holds a value such as `claude_chat_created`. Further fields depend on the type, for example `claude_chat_id` on chat events and `claude_file_id` on file events. Both organization fields can be `null` for events tied to no organization, such as activities that belong to an account. On a copied activity they name the organization it was copied to.